The cached prefix of a Claude Messages API request is the opening part of the prompt that prompt caching reuses from one turn to the next. It starts with the `tools` array, and the top-level `system` field comes ahead of every entry in `messages`. This order sets the cost of an edit. Changing `tools` invalidates the prompt cache for the entire conversation, since nothing precedes it. Changing `system` alters the beginning of the prompt and invalidates the cache for everything after it, which includes all of the messages exchanged so far.